Prompt caching is a Claude API feature that lets the API resume from a specific prefix of a prompt, meaning an opening portion that was already processed in a recent request. Reusing that work significantly lowers both processing time and cost. The gain applies to repetitive tasks and to prompts that carry consistent elements from one call to the next.